Browser sign-in and Managed authorization are two ways members can authenticate a connector in Claude, and both can be on for the same connector at once. Managed authorization belongs to Enterprise-managed auth, which is available on Team and Enterprise plans and lets admins provision connector access centrally. When both options are on, Claude tries Managed authorization first. If that attempt fails, Claude prompts the user to sign in individually, so members aren't locked out of the connector while an identity provider issue gets resolved.